"Only batch tool calls that are independent of each other." is a system prompt instruction for parallel tool use on the Claude API. A batch is the set of `tool_use` blocks that Claude returns in one assistant turn. Adding the sentence reduces how often calls that depend on one another show up together in the same batch.